Someone who has spent 3 months steadily drafting governance docs, reviewing them or facilitating discussions for MCP can be put forward by a current member or Lead. If 7 days pass without an objection from a Lead, Core Maintainer or Lead Maintainer, the nominee meets the conditions for joining the Model Context Protocol Governance Working Group as a WG Member.